**One step of my Claude workflow generates piles of intermediate material. Can I keep it out of the main conversation?**

*It digs through lots of search results, and the main agent mostly just needs the conclusion.*

Hand that step to a subagent, a separate agent that carries out one piece of the job so the bulky intermediates stay out of the main model's context. This fits when the step is self-contained, and the subagent can optionally run on a cheaper model for extra savings. The test is what your deciding model requires. If it needs to see those intermediate results to judge well, don't delegate. You said "mostly," so check that against your eval before keeping the split.